Effort, the parameter that sets how deeply the model thinks, has five levels, and Claude Fable 5.2 (`claude-fable-5-2`) and Claude Mythos 5.2 (`claude-mythos-5-2`) support all five. The default level on both models is `high`. This is unchanged from Claude Fable 5.1, so a request that specifies no effort keeps the same default level after a migration from that model.